The social-content-engine skill, part of Anthropic's small-business plugin in the GitHub repository anthropics/knowledge-work-plugins, includes a Shopify reference file, `shopify-assets.md`. It describes what happens when Shopify is connected: product photos, titles, descriptions and prices flow straight into design fields and captions. According to the reference, this removes the two steps that owners abandon on, which are hunting for a photo and retyping a price that they then get wrong.